Any member of a Claude Enterprise organization can be the person for whom Claude calls an MCP tunnel route. An administrator who wants an inventory tool on an internal Model Context Protocol (MCP) server available to some members and not to the rest needs a control elsewhere than the route, which only tells the tunnel's proxy where to forward requests. The place for it is the tunneled MCP server: restrict access there.